At an event ticketing company, an engineer is about to give Claude her own full-access key so that it can look up orders in a busy company-wide Slack channel. The key can also issue refunds and cancel events.

The key would be stored as a credential in a Claude Tag Bundle, which holds credentials for outside services and is attached to Slack channels or workspaces. Credentials are added through the Claude Tag API (beta, Claude Enterprise organizations only). Anyone who can work with Claude where the Bundle is attached can have Claude use the credential, so everyone who can work with Claude in that channel could put her key to use.

The rule is to give each secret only the access that Claude needs. She creates a key at the ticketing service that can only look up orders and adds that one to the Bundle.